`agent` and `environment_id` are the only required parameters when creating a Claude Managed Agents session. `agent` is a string or an object that identifies a previously created agent, while `environment_id` is a string naming the environment, the template for container provisioning. Seven other parameters are optional: `title`, `resources`, `initial_events`, `vault_ids`, `budget`, `async_tools` and `metadata`. A request with just the required pair looks like this in the TypeScript SDK's beta namespace:

```ts
const session = await client.beta.sessions.create({
  agent: agent.id,
  environment_id: environmentId,
});
```